To save effort, a contractor wrapping a property-management API built one general tool that can fetch records and also create, change or remove them. Its description carefully explains which uses are safe and which alter data. He plans to submit the server for listing and assumes the explanation covers him.

It does not, according to the tool-design reference of the `build-mcp-server` skill in the `mcp-server-dev` plugin. For an MCP server submitted to the Anthropic Directory, read and write operations must be in separate tools, and this is a pass/fail review criterion. A single tool that accepts both GET and POST/PUT/PATCH/DELETE is rejected. The reference states that documenting safe versus unsafe use within one tool's description does not satisfy the requirement.

Before submitting, he splits the tool, so that the GET operations sit in tools separate from those that write.